`server_timeout_minutes` takes an integer from 15 to 60 and sits at the top level of a Claude API request. It shortens the server timeout, the time the API works on one request, from its default of 60 minutes. The request must also send the beta header `resumption-2026-10-08`.

```json
"server_timeout_minutes": 45
```

In Resumable Messages (beta), a resuming request, which continues a stopped turn, may set the field to a different value than the earlier request did.